**Q: I route Claude Code through our LLM gateway by setting `ANTHROPIC_BASE_URL`. I figured Remote Control wouldn't care which endpoint I use. Wrong?**

It does care. Remote Control, the Claude Code feature for continuing a local session from claude.ai/code or the Claude mobile app, is unavailable whenever `ANTHROPIC_BASE_URL` points at a host other than `api.anthropic.com`. An LLM gateway counts as such a host, and so does a proxy. To use Remote Control, unset the variable. If you exported it in your shell, that looks like this:

```bash
unset ANTHROPIC_BASE_URL
claude remote-control
```